**429 vs 529 on the Claude API: same thing with a different number?**

They differ in whose load is behind them. A 429 `rate_limit_error` is about your own organization's usage: it hit a rate limit, reached its usage tier's monthly spend cap, reached a spend limit on the Claude Code workspace, or increased its usage sharply. A 529 `overloaded_error` says the API itself is temporarily overloaded, which can happen when traffic is high across all users.

So for a 429, examine your organization's traffic and spending, and note that the tier spend-cap variety keeps failing until access resumes. A 529 doesn't have to involve your volume at all. It can also mean the API can't compile your JSON output schema right now, in which case you retry later.